Rather than working through every step alone, you can hand off the job of connecting an Azure Key Vault key to Claude Platform or Claude Enterprise. The feature being configured is customer-managed encryption keys (CMEK), and a single line is enough to request the help:

```text
/claude-api help me configure a customer-managed encryption key with Azure Key Vault
```

Enter that line as a prompt in Claude Code.